# Worked example: one security reviewer, two strictness levels (Python Claude Agent SDK)

Suppose a service reviews pull requests, and some reviews have higher stakes than others. The Claude Agent SDK lets a subagent, which is a separate agent instance that the main agent delegates to, be defined from runtime conditions. The technique is a factory function that returns an `AgentDefinition`.

```python
import asyncio
from claude_agent_sdk import query, ClaudeAgentOptions, AgentDefinition


def create_security_agent(security_level: str) -> AgentDefinition:
    is_strict = security_level == "strict"
    return AgentDefinition(
        description="Security code reviewer",
        prompt=f"You are a {'strict' if is_strict else 'balanced'} security reviewer...",
        tools=["Read", "Grep", "Glob"],
        model="opus" if is_strict else "sonnet",
    )


async def main():
    async for message in query(
        prompt="Review this PR for security issues",
        options=ClaudeAgentOptions(
            allowed_tools=["Read", "Grep", "Glob", "Agent"],
            agents={"security-reviewer": create_security_agent("strict")},
        ),
    ):
        if hasattr(message, "result"):
            print(message.result)


asyncio.run(main())
```

Three names come from `claude_agent_sdk`: `query`, `ClaudeAgentOptions` and `AgentDefinition`. The `allowed_tools` list includes `"Agent"`, the tool through which Claude invokes subagents, next to the three read tools.

Two fields depend on the argument. The system prompt describes a strict or a balanced reviewer, and `model` becomes the alias `"opus"` for strict reviews and `"sonnet"` otherwise, which puts the more capable model on the high-stakes work. The tool list stays `["Read", "Grep", "Glob"]` at both levels.

The factory call sits inside the `agents` option, under the key `"security-reviewer"`. Since the agent is created at query time, the next request can pass another level and get different settings.